**`github` as a marketplace source and as a plugin source**

In Claude Code, `github` names a GitHub repository in two contexts, and its fields depend on the context. A marketplace source says where `marketplace.json` is fetched from, and there `github` takes `repo`, `ref`, `path`, and `sparsePaths`. A plugin source says where one plugin entry is fetched from, and there `github` takes `repo`, `ref`, and `sha`, with no `path` field. This is a plugin source:

```json
{
  "name": "formatter",
  "source": {
    "source": "github",
    "repo": "owner/repo",
    "ref": "main"
  }
}
```